In the article introducing "The founder's playbook," dated May 14, 2026, Anthropic describes a change in what a startup founder does as AI reshapes company building. The founder's role, it says, is shifting from individual contributor to orchestrator. By Anthropic's account, this shift allows founders to focus on the work that only they can do.